**When no native Claude connector exists for a tool**

A small-business owner may need Claude to reach a tool for which discovery finds no native Claude connector. The build then goes through the Zapier MCP server. That route involves signing in to Zapier, confirming the app and the needed action are there, linking the app's own account, turning on only the actions named in the scope, running a test on the owner's real use case, and working out what Zapier's per-task billing will come to. These steps are written up in `use-zapier.md`, a reference file of the build-connector skill in Anthropic's small-business plugin (repository anthropics/knowledge-work-plugins).